`client.beta.organization.federation.rules` is the Python SDK accessor for federation rules, one of the workload identity federation (WIF) resources in the Claude Admin API. It provides `create`, `list` and `archive`, and it calls `/v1/organizations/federation_rules`. Authentication must be an `org:admin` OAuth bearer token, because these endpoints refuse API keys.

```python
for rule in client.beta.organization.federation.rules.list():
    print(rule)
```

Command-line users have `ant beta:organization:federation:rules create|list|archive`.